**Q: I'm looking at a `tool_result` event from Cowork and I want to know how that call got permission to run. I don't see it in this event. Where do I look?**

The approval is recorded in a different event. Cowork's OpenTelemetry export, available on Team and Enterprise plans, includes a tool decision event for tool permission decisions, separate from the `tool_result` event logged when the tool finishes. The two are tied together by `tool_use_id`, the unique identifier of a single tool call. Copy that value from the `tool_result` event, then search your collector's data for the tool decision event with the same `tool_use_id`. That event shows how the call was approved.